# API key endpoints in the Claude API's beta organization API

The Claude API's beta organization API has a resource for the API keys of an organization. It consists of six endpoints, and every path begins with `/v1/organizations/api_keys`. Two of the endpoints use GET and four use POST.

| Endpoint | Method and path |
|---|---|
| List API Keys | `GET /v1/organizations/api_keys` |
| Retrieve API Key | `GET /v1/organizations/api_keys/{api_key_id}` |
| Update API Key | `POST /v1/organizations/api_keys/{api_key_id}` |
| Enable API Key | `POST /v1/organizations/api_keys/{api_key_id}/enable` |
| Disable API Key | `POST /v1/organizations/api_keys/{api_key_id}/disable` |
| Revoke API Key | `POST /v1/organizations/api_keys/{api_key_id}/revoke` |

List API Keys is the only one of the six that is called on the bare path. The other five address one key, and `{api_key_id}` in their paths stands for that key's ID.

Retrieve and Update share a path and are told apart by HTTP method alone. A GET to `/v1/organizations/api_keys/{api_key_id}` is Retrieve API Key, while a POST to the same address is Update API Key.

Retrieve API Key returns information about one API key in the organization, found by its ID. It is part of the Admin API, a caller needs an Admin API key to use it, and its intended purpose is programmatic key management. The key's secret value is never included in what it returns.

The remaining three endpoints each add a verb after the key's ID: `/enable`, `/disable` or `/revoke`.